Testing a plumbing dispatch app, a developer loses agent notifications twice in one week. First, the web framework bounced `/webhook` to `/webhook/`. Later, the registered hostname began resolving to an office machine's private address. Each time delivery stopped at once.

Two conditions disable a Claude Managed Agents webhook endpoint immediately:

- A `3xx` response. Redirects are never followed, so the first attempt disables the endpoint, with no retry. The `disabled_reason` reads `auto-disabled: endpoint URL returned a redirect (3xx)`.
- A URL that resolves to a non-public IP at connect time. The reason reads `auto-disabled: endpoint URL resolved to an invalid address`.

The registered URL should be the exact final path, served over HTTPS on port 443 at a publicly resolvable hostname. After fixing the cause, the developer reverses the disable in the Console. Events emitted in the meantime are not replayed, so affected sessions must be fetched.